# Choosing Between `/shorten` and `link-hygiene` in the Linkly Plugin

The Claude marketplace lists a Linkly plugin that runs on the official Linkly MCP (Model Context Protocol) connector. It makes branded short links, follows click analytics, and helps keep the links in your docs healthy. The plugin includes a command, `/shorten`, and a skill, `link-hygiene`. The job at hand decides which one fits.

**You have a URL, or several, and want short versions.** Use `/shorten`. The command accepts one or more URLs and shortens them with Linkly.

**You want to give the short link a name.** This is also a case for `/shorten`, which lets you name the link if you choose. A name is not required.

**A campaign's links need matching tags.** Turn to `link-hygiene`. It can shorten links in bulk while applying consistent UTM tags, which are tracking parameters added to a URL.

**You suspect that a README or document contains dead links.** The `link-hygiene` skill audits the links in a document, README, or campaign, and it uses Linkly analytics to find dead ones.

**The question is whether links are getting clicked.** Checking click performance is part of `link-hygiene`, and so is identifying links that underperform.

| Need | Component |
|---|---|
| Shorten one or more URLs | `/shorten` |
| Optionally name a link | `/shorten` |
| Bulk-shorten with consistent UTM tags | `link-hygiene` |
| Check click performance | `link-hygiene` |
| Find dead or underperforming links | `link-hygiene` |